# Admin Q&A: Claude Science isn't on for our organization

Access to the standalone Claude Science app ended on December 16, 2026 (January 8, 2027 for Enterprise). Claude Science continues in beta inside Claude.

**Can members use it if we do nothing?** No. They can use it once it's available for your organization and you turn it on. Their app work stays where it is, but the app no longer opens it.

**How do we know whether it's available?** Look at **Organization settings > Claude Science**. An organization that is waiting for access gets an email when it can turn Claude Science on.

**Can members move work while we wait?** They may be able to, provided **Allow members to add previous Claude Science app work** is on. That setting is in **Organization settings > Claude Science**. Custom roles that need it must also have **Add previous Claude Science app work** turned on in **Organization settings > Roles**.

**What if our data and compliance configuration isn't supported yet?** An Owner or Primary Owner can check whether the same setting is available and turn it on, along with the role permission if you use custom roles. If it's unavailable or you leave it off, ask members to keep their own copies of the files and chats they need.

**How do members read chats without the app?** Adding them at claude.ai/move-claude-science is the main route. Members who can't, and who are allowed to use Claude Code with those chats, can have it read the chats and save them on their computer with copies of their files.

**Is there a deadline?** With HIPAA compliance enabled, members can't add work after March 31, 2027.